**I thought everything that crosses a Managed Agents SSE stream also gets logged. Why are the `event_delta` entries missing when I list events afterwards?**

Those two preview event types are an exception. In Claude Managed Agents (beta), `event_start` (which announces an upcoming event) and `event_delta` (which carries a piece of its text) are never persisted. They exist only on the live SSE stream. `GET /v1/sessions/{id}/events` never returns them, and neither does any thread's event history, so checking a subagent's thread won't turn them up.

They don't even have an `id` or `processed_at` of their own. The only identifier they carry is the `id` of the event being previewed. What history does give you is the buffered `agent.message` with that `id`, which holds the complete text and is the authoritative record.